**Where to add a folder or files to a project, by Claude Desktop version**

Adding a folder to a project in Claude Desktop in third-party (3P) mode starts from **Add** beside the **Folder** row. Versions older than 19.9903.0 show no rows, only **Context** and **Memory** headings, so the equivalent control is the **+** beside **Context**, under which the folders appear. Adding files uses the **Files** row, present from 20.3155.0. All of this sits on the project's page, along with its tasks, its chats, and, in the row layout, **Instructions**, **Memory**, and **Scheduled**.